A team with a commerce agent already running can see how it lines up with the reference in anthropics/commerce-agents and choose what to change. The existing agent gets mapped, a row-by-row comparison against the reference follows, and the rows the user selects are converted. In Anthropic's commerce-builder plugin for Claude Code, the command for this is `/review-commerce-agent`.